**An agent loses its stream after Claude asked for tools**

Picture an agent on a message thread, a beta feature of Claude's Messages API. Its stream drops, and the portion saved by the SDK thread helper finishes with tool calls. In most setups the agent's next message should supply answers to them. One condition reverses that advice. The agent must skip the calls and open a new thread, using a create request that excludes the partial response and closes with the agent's own last message, whenever the request involved a strict tool or a JSON output format.